A user can cause certain shell commands to skip the sandbox in a Claude Desktop Code session, even on a device where that sandbox is up and limiting other commands. Such a command first passes Claude Code's normal permission flow and then runs without sandbox limits. The mechanism is a match against `sandbox.excludedCommands`, which lives in the user's personal Claude Code settings.